**Carrying a managed agent over to a second notebook**

A second Python notebook that wants to run the same Claude Managed Agents analyst needs three values: the environment's ID, the agent's ID and the agent's version. The Claude Cookbook data analyst example stores them in a `.env` file, converting the version to a string first. That file must already be listed in `.gitignore` when it is written, and it must stay out of every commit. The writing is done by python-dotenv's `set_key`, under the names `ANALYST_ENV_ID`, `ANALYST_AGENT_ID` and `ANALYST_AGENT_VERSION`.

```python
set_key(".env", "ANALYST_ENV_ID", env.id)
set_key(".env", "ANALYST_AGENT_ID", agent.id)
set_key(".env", "ANALYST_AGENT_VERSION", str(agent.version))
```